Hackathons are recommended in Anthropic's Enterprise AI Transformation Guide as a form of experiential AI learning. They bring energy and experimentation to what could otherwise feel like mandatory corporate training, the guide says. When teams compete to solve real business problems using AI, learning happens organically, and the guide claims that the resulting enthusiasm is something top-down mandates can never achieve.